**Fast mode: one Opus model graduated, two did not**

Fast mode split into two states on October 15, 2026. For Claude Opus 5.5 it left research preview, so developers no longer had to request access or send the `fast-mode-2026-02-01` beta header, and requests that still include the header keep working. For Claude Opus 5 and Claude Opus 4.8 it remained in research preview, which meant fast mode requests to either of those models had to keep sending `fast-mode-2026-02-01`.